**Fixing a Python helper that screens out Claude tiers**

In a Claude model × effort cost search, the cost-plausibility screen decides which model tiers become grid rows and which move to an extension above the grid. This helper tries to implement it:

```python
def exclude(prices, baseline_tokens, next_tier_medium_cost):
    estimate = sum(prices[k] * baseline_tokens[k] for k in prices)
    return estimate > next_tier_medium_cost
```

**Bug 1: mismatched effort.** The estimate is for the tier's low-effort cell, but `baseline_tokens` was recorded at the baseline's own effort. Such a profile overstates a low cell by roughly the effort ratio, which pushes the tier toward an exclusion nobody notices. The correct input is a low-effort billing texture (the token profile per task). The round-0 diagnostic already bought one, since the old-model cells that measured effort sensitivity also supply it. When only the baseline's own-effort texture exists, discount it by the measured round-0 effort ratio first.

**Bug 2: a bare point estimate.** Measured projections have missed by about 2× optimistically and 2.8× pessimistically, so one number cannot show that a tier is too expensive.

**Bug 3: a missing condition.** Exclusion also requires that no measured or reported token-economy evidence suggests the tier closes the gap in this workload's regime.

One way to express the repaired test:

```python
def exclude(prices, low_effort_tokens, next_tier_medium_cost,
            economy_evidence_closes_gap):
    estimate = sum(prices[k] * low_effort_tokens[k] for k in prices)
    best_case = estimate / 2.8  # estimate may be pessimistic
    return (best_case >= next_tier_medium_cost
            and not economy_evidence_closes_gap)
```

The tier now leaves the grid only when both conditions hold: nothing within the error band brings its low cell under the next tier down's medium cell, and no token-economy evidence points the other way.